**One flag is set, yet Claude still wants to register**

Yusuf builds a connector for a bike-share network. He switched on the setting that lets apps identify themselves by URL, but during sign-in Claude goes looking for a place to register, which his server doesn't offer.

The URL-based method is the Client ID Metadata Document (CIMD): Claude's `client_id` is an HTTPS URL that the authorization server fetches. Claude normally selects CIMD only when the authorization server's RFC 8414 metadata advertises two things together, `client_id_metadata_document_supported: true` and `"none"` within `token_endpoint_auth_methods_supported`. Otherwise Claude looks for a `registration_endpoint`.

Yusuf had only the first. His metadata needs both lines:

```ts
token_endpoint_auth_methods_supported: ["none"],
client_id_metadata_document_supported: true,
```

The `"none"` value matters because Claude's CIMD client authenticates as a public client in that case, so his token endpoint must accept PKCE-only requests with no client secret.